The `supplier-quote-request` skill, part of the Claude for Manufacturing plugin in the anthropics/claude-plugins-official repository, spends most of its effort assembling a quote package for a supplier and reporting what is missing from it. Two conditions are handled differently: a revision mismatch and restricted data. These are its hard stops, meaning they block the work outright. The skill's reference file, `hard-stops.md`, states that "no amount of user insistence converts them into a warning."